**How to build a first dashboard in Claude Data**

Claude Data (Pro, Max, Ultra, Team, and Enterprise plans) builds dashboards and other results from plain-language questions about company data.

**1. Connect the data first.** Nothing can be created until the data you want to ask about is connected. You have two kinds of source to choose from:

- A data warehouse, meaning your company's data platform, such as Amazon Redshift, BigQuery, ClickHouse, Databricks, or Snowflake.
- Another app you have connected to Claude. With Salesforce connected, for example, you can ask for a dashboard of your opportunities.

**2. Pick a starting point.** You can ask in any chat, with a request such as "Build a dashboard of this quarter's revenue by region." You can also go to the "Artifacts" tab, select "Data," and describe what you want to make. Either way, the result is saved in the Artifacts tab.

**3. Phrase the request as a question.** State what you want to know, not only what to chart. "How do this month's signups by channel compare with last month's?" gets you further than "a signups chart." If you know which table or app holds the data, name it.

**4. Refine the result.** Ask for changes in the chat, such as "Add a filter for region" or "Change this to a weekly view." For a change you would rather make yourself, click a title, caption, or chart and edit it directly, with no request to Claude. Those direct edits appear in the dashboard's version history, the list of its earlier versions.